A developer building a warehouse reordering assistant handed tool execution to a library helper, and now some purchase orders simply hang. The agent runs on Claude Managed Agents, and its `place_order` tool is a custom tool, meaning the application executes it rather than Anthropic. The helper is the SDK's session tool runner, available in Python, TypeScript and Go, which runs custom tool calls for you.

The runner does not make approval decisions. Each `agent.custom_tool_use` event carries an `evaluated_permission`, and when that value is `ask`, the application's own event loop must allow or deny the call by sending a `user.tool_confirmation`. The developer had set the tool's `permission_policy` to `auto` and assumed that no approvals would arise, but `auto` can return `ask` too. The latest SDK's runner holds such a call until the confirmation is sent, so the fix is an event loop that answers every `ask`.